Right now, when Anthropic reports a change in the encryption key of a subtitle-generation tool, the handler writes one log line and stops. The developer wants it to find out the key's actual state.

With organization webhooks (beta, Claude API), the handler for `external_key.failed` or `external_key.recovered` starts by returning `2xx`. It then validates the customer-managed encryption key (CMEK), putting the event's `data.id` in the path and authenticating with an Admin API key or an `org:admin` token:

```
POST /v1/organizations/external_keys/ekey_011CZkZFr7KpXc4nMgSvQh3w/validate
```

The response's `status` sets the next step. On `failure` with an `error` message that says to try again, the handler does what the message says and validates again. On `failure` with any other message, the fix comes from CMEK troubleshooting, so the handler can pass the message to an engineer. On `success`, each workspace that uses the key still needs a check, because validation tests one at most.